**The "Threats" table in the vulnerability detection agent's output**

The "Threats" table belongs to the sample refined THREAT_MODEL.md in the Claude Cookbook recipe "The vulnerability detection agent" (April 22, 2026; Python Claude Agent SDK; claude-opus-4-7). Its header is:

```
| id | threat | surface | asset | impact | likelihood |
```

The ids run from T1 through T11. Threats T1 to T5 concern specific code in canary.c, the recipe's demo file with planted bugs, and they cite the lines involved. T1, for example, cites canary.c:8-9.